**Deciding whether to send a version header**

Lena maintains a shared HTTP wrapper for her engineering team. She is adding a call that relabels permission groups in their Claude Enterprise organization, and her configuration file asks her to mark each header as mandatory or not. She is unsure about the one that carries a version date.

For the Claude API's beta Update RBAC Group endpoint, `POST /v1/organizations/rbac_groups/{rbac_group_id}`, which changes the name of an RBAC (role-based access control) Group, `anthropic-version` is an optional string header. Anthropic's example request includes it with this value:

```
anthropic-version: 2026-10-21
```

Lena marks the header as optional and sets `2026-10-21` as her wrapper's value, matching the example. In the wrapper's comments she records the endpoint's limits: it is available to Claude Enterprise organizations only, and it cannot modify groups provisioned by an identity provider (source type `"scim"`).